**What does Claude Code do when /loop gets an interval?**

*When I type `/loop` with a time like five minutes, what is set up, and how do I know it worked? Do I need to write cron syntax myself?*

No cron syntax is needed. You supply the interval in short form, followed by the prompt:

```text
/loop 5m check if the deployment finished and tell me what happened
```

Claude then does three things. It converts the interval to a cron expression, schedules the job, and confirms the cadence and the job ID back to you. That confirmation tells you the job exists and how often it will fire. From then on your prompt runs on that fixed schedule while the Claude Code session stays open.